"00b — Judge setup" in the Claude Code Migration Kit carries a maturity warning: "Designed, not yet dogfooded — see RUN-NOTES." Users are told to treat its output "as a draft to debug, not a verdict to believe." The judge it builds is a harness that evaluates original and ported code on equal terms. The kit's Runs 1–3 built their judge inside Step 6, the late-judge failure that the prompt exists to prevent, and Run 1's referee shipped two comparator bugs before it could be trusted.